List requests to a self-hosted Claude Managed Agents server can time out under load. The server holds the request for up to 60 seconds and then returns a `529` error. Retry after the time given in the `retry-after-ms` header. To reduce the load, request smaller pages or send fewer requests at once.